A contractor sketching a Windows video app for a yoga studio has three questions on her whiteboard. When should the instructor's own camera appear? When should each attendee's picture appear? When should a departed attendee's window be removed?

The Zoom plugin's Windows Canvas API example, in Anthropic's knowledge-work-plugins repository, answers each with a Zoom Video SDK callback, a method that the SDK calls when an event occurs. The Canvas API lets the SDK render video directly to an app's window, and subscribing is how the app attaches a user's video to that window.

- In `onSessionJoin`, the app subscribes to self video, meaning the local user's own video.
- In `onUserVideoStatusChanged`, the app subscribes to a remote user's video when that video is on.
- In `onUserLeave`, the app unsubscribes and cleans up.

`onUserJoin` has no place in this flow, because video may not be ready yet when a user joins.